The ICD-10 connector for Claude is intended for six groups of healthcare users:

- medical coders and health information management professionals
- revenue cycle management teams and billing specialists
- Clinical Documentation Improvement (CDI) specialists
- healthcare IT and electronic health record (EHR) integration teams
- medical auditors and compliance officers
- healthcare data analysts and population health teams

It gives all of them access to ICD-10-CM diagnosis codes and ICD-10-PCS procedure codes.